A data analyst at a publishing house builds a chart of how many people join and leave design projects. The totals look wrong, because some entries turn out to be whole groups or automated agents rather than individuals.

The Compliance API feed (`GET /v1/compliance/activities`) distinguishes them with `principal_type`. The field appears on three Claude Design membership activities: `design_project_member_added`, `design_project_member_removed`, and `design_project_member_role_updated`. It takes one of three values:

- "account" is a user.
- "compartment" is a named access group.
- "trusted_service" is an authorized agent.

To count individual people, she keeps only records where `principal_type` is "account" and charts groups and agents as separate series. Because all three activity types use the same values, one rule covers grants, removals and role changes.